**Q: If something I say to a client falls outside the definition of an advertisement, I assume no SEC content rules touch it. Is that how the Claude for Financial Advisors checklist sees it?**

No. The SEC compliance checklist in Anthropic's plugin does list exclusions from the Rule 206(4)-1 definition of advertisement: extemporaneous live oral communications, information in regulatory filings, and most one-to-one communications without hypothetical performance. Falling under an exclusion doesn't remove the Section 206 antifraud duties, though. The checklist says those duties apply to all of an adviser's client communications, advertisement or not, and summarizes them as no untrue statements, no misleading omissions, and disclosure of conflicts. This reflects the checklist's snapshot of the rules as of July 2026.